Claude Haiku 5.5 has two price tiers, and the size of the prompt decides which one applies. Prices are quoted per MTok, meaning per million tokens. When the prompt is 100K tokens or fewer, input costs $0.10 and output costs $0.50 per MTok. Above 100K prompt tokens, the rates are $0.50 for input and $2.50 for output per MTok.